**Getting connector, plugin, skill or artifact activity for an organization**

Activity data on an organization's connectors, plugins, skills and artifacts has one GET endpoint per subject under /v1/organizations/analytics/, named /connectors, /plugins, /skills and /artifacts. The item types follow the subject: `BetaAnalyticsArtifactActivity` for artifacts, `BetaAnalyticsSkillActivity` for skills, `BetaAnalyticsPluginActivity` for plugins and `BetaAnalyticsConnectorActivity` for connectors, always inside a `SyncPageCursor`. The Anthropic Python SDK reaches them through the beta methods `.artifacts.list`, `.skills.list`, `.plugins.list` and `.connectors.list` on `client.beta.organization.analytics`.

```python
skill_activity = client.beta.organization.analytics.skills.list(**params)
# SyncPageCursor[BetaAnalyticsSkillActivity]
```